**The Auto mode test steps tell me to change "Server-side Auto mode checks" and to check my gateway. We're on Bedrock Mantle and have no gateway. Do I still turn that setting on?**

You can skip it. The **Server-side Auto mode checks** setting in Claude Desktop has no effect when the inference provider is Amazon Bedrock Mantle, so ignore every instruction about it in "Test Auto mode checks on one device" and begin at the step **Start a Code session in Auto mode**.

For the gateway advice, substitute your proxy. Where the test's results table says to check a gateway, check the proxy that you set with a base URL key, if you use one. The test passes when the diagnostic report has a `verdict` line and no `no_verdict` line.